A maintenance engineer inherits a Flutter app for field-service video calls. After updating dependencies, she finds that a named constant copied from an older code sample no longer matches what her installed Zoom package uses, and she suspects her own mistake.

The zoom-video-sdk-flutter skill, in the partner-built Zoom plugin at anthropics/knowledge-work-plugins, warns about this kind of mismatch: "Feature support and enum names can drift by wrapper/native version." With the Zoom Video SDK, both the features that are supported and the names of enums can vary depending on the Flutter wrapper version or the native SDK version. The skill includes two troubleshooting documents that bear on her case: Version Drift at `troubleshooting/version-drift.md` and Deprecated and Contradictions at `troubleshooting/deprecated-and-contradictions.md`.